**Does "Test link only" mean Anthropic turned my connector down?**

**Answer:** No. A rejection reads **Not approved**. In the Claude Console's **Sign-up with Claude** column, **Test link only** tells you one thing: the **Continue with Claude** dialog box, which offers sign-up to people who add your connector, currently appears only on the connector's test page. That status doesn't settle whether you passed review, because an approved connector also shows **Test link only** until Anthropic switches the dialog box on. Submitting an approved connector a second time is the thing to avoid. Ask Anthropic support whether yours was approved. Sign-up from your connector is in beta, as part of Signing in with Claude.